**Q: My understanding is that all Panther instances run together in one shared AWS account, kept apart by permissions. Correct?**

No. Panther CEO William Lowe describes separation at the account level. In Anthropic's case study on Panther, the cloud security monitoring platform that uses Claude in Amazon Bedrock, he says: "Each new Panther instance deploys in its own AWS account, providing true isolation while maintaining consistent security controls." Lowe also ties this design to speed: "Accessing the service through account-level integration really speeds things up." The case study adds that the deployment architecture enables rapid scaling and seamless updates.